An organization may want developers to operate the iOS Simulator pane in the Claude Code desktop app themselves while Claude has no tools for it, with no way for anyone to re-enable those tools from within the app. The key for this is `disableMobileSimulatorTools`. An administrator deploys it through managed settings, its only scope. It matters just to the desktop app, since the terminal CLI pays no attention to it.